**Q: A colleague told me to click "Manage access" on the smart reports page in Claude Enterprise, but there's no such button for me. Bug?**

Most likely it's your role. The **Manage access** button controls who can run smart reports (the reports on how your organization uses Claude), and it's hidden from anyone who lacks a qualifying role. You qualify if you are:

- an Owner or Primary Owner, or
- in a custom role that has both the **Analytics** permission and the **Identity & Access** permission

A custom role with just one of those two permissions doesn't count. Note also that the list is narrower than the list of people who can run reports: Admins can always run smart reports, but the Admin role isn't among those that manage access.